A hobbyist is adding Claude account login to a board-game score tracker. The sample code she adapted reads a signed token from a file, but she has no identity provider and no such file, and she wonders whether she is stuck.

That token is a client assertion, a short-lived JWT, and not every app in Sign in with Claude (a beta service) uses one. What an app sends to `auth.claude.com` depends on how it authenticates:

- An app using a client assertion sends `client_assertion_type` and `client_assertion`.
- An app with a client secret sends `client_secret` where those two fields would have gone.
- A public client has no client assertion, so it drops both fields along with the function that reads the file.

If her tracker has a client secret, she swaps in `client_secret`. If it is a public client, she deletes the assertion code.